**What a grading disagreement reveals**

When a scientist and Claude reach different verdicts on the same line while scoring a skill's result, that line is too vague and needs new wording. To surface such lines, the scientist scores the output personally, then requests from Claude a pass or fail on every line along with supporting evidence, and compares the two sets of grades. Claude Academy's AI Fluency for Scientists (beta) course teaches this comparison as the way to check an eval for a skill.